**So once every row in `test-results.json` is true, the evaluator has signed off on all the features. That's how cwc-long-running-agents works, isn't it?**

Not by default. In the anthropics/cwc-long-running-agents loop, the builder agent is the one that writes `test-results.json`, the contract file tracking whether each feature passes. The verify-gate hook requires the builder to read an evidence file before such a write. The evaluator subagent returns a separate verdict, `PASS` or `NEEDS_WORK`. An all-true file therefore records what the builder wrote after opening evidence.

If you want "all true" to mean "independently confirmed," the README says to have your wrapper write the contract when the evaluator returns `PASS`, instead of leaving that write to the builder.